Counting how often people looked at a chat, file or project is not something the Claude Compliance API Activity Feed's view events support. A background fetch generates a record, a repeated fetch generates another, and a cached copy can appear on screen with no fetch at all. Timing also differs among the mobile, desktop and web apps, so totals shift by platform and track neither screens seen nor messages sent. What is logged is an app loading content from Anthropic's servers, under `claude_*_viewed` types such as `claude_project_viewed`, `claude_chat_viewed` and `claude_file_viewed`.